A wedding-planning agency runs two plugins, one for seating charts and one for vendor emails. Both show check errors this morning, and the developer plans to re-upload both at once.

The errors deserve separate handling, because Claude Platform's Plugins API gives each `errored` content scan a `reason`.

The seating plugin reads `scan_did_not_finish`: the scan did not finish, or its result is no longer available. It needs a new scan. For an organization-owned plugin in a `manual` marketplace, uploading the same files as a new version provides one.

The email plugin reads `scan_unavailable`: the scan could not run, or its result is unavailable at the moment. Here she checks the unavailable result before doing anything else, since while results are unavailable every scanned version in a response reads `scan_unavailable`, even a `completed` one. She starts by reading the version again after a few minutes.